**Grading the work from the very first call**

Fatima leads training design at a hospital supplier. Her agent writes onboarding guides, and she checks each one by hand against a list of criteria. Her developer wants that grading to be part of the job from the moment the session starts.

In Claude Managed Agents (beta, `managed-agents-2026-04-01`), the developer adds a `user.define_outcome` event to the `initial_events` list passed to `sessions.create`. That list seeds a session with events at creation time, so the outcome event can sit beside the `user.message` that describes the guide. The session's work is then graded against a rubric, which is where Fatima's criteria go.

Two rules apply. The event must include a rubric, and each create call allows only one `user.define_outcome`. Because `initial_events` validation is all-or-nothing, a failing event means no session is created. In Python, `initial_events` needs `anthropic>=0.118.0`.